**Shape of an image block with `transformations`**

`transformations` sits at the top level of an image content block in a Claude Messages request, beside `type` and `source`. Its value is an object, and the key `oversized_image` set to `"error"` opts that image out of automatic resizing. The block below carries a base64-encoded PNG. If this image would be resized, the request is rejected instead.

```json
{
  "type": "image",
  "source": { "type": "base64", "media_type": "image/png", "data": "..." },
  "transformations": { "oversized_image": "error" }
}
```